**The `mangle` `PREROUTING` rules that block sandbox pings**

These two rules drop IPv4 and IPv6 echo requests from pods on a node that hosts self-hosted Claude Managed Agents sandboxes:

```bash
iptables -w -t mangle -I PREROUTING 1 -i veth+ -p icmp --icmp-type echo-request -j DROP
ip6tables -w -t mangle -I PREROUTING 1 -i veth+ -p ipv6-icmp --icmpv6-type echo-request -j DROP
```

Use them when the Kubernetes network plugin lets pings through. Swap `veth` for the pod interfaces' prefix shown by `ip link`; if the interfaces have a `master`, such as `cni0` on k3s, that name replaces `veth+`. Run both on every sandbox node and at every boot, then confirm that a pod-to-pod ping reports `100% packet loss`.